**Removing `nullable` from an OpenAPI-derived schema**

`nullable` belongs to OpenAPI and is not a JSON Schema keyword. It has to be deleted before the schema is used for Claude structured outputs, the feature that makes Claude's response follow a JSON schema. Any other keyword that isn't part of JSON Schema has to go as well. A property copied from a spec like this:

```json
{"type": "string", "nullable": true}
```

is sent in `output_config.format` without the OpenAPI keyword:

```json
{"type": "string"}
```